A developer reading the anthropics/k12-teacher-skills repository on GitHub sees a Markdown outline for the teacher's plan and wants to know how it turns into a structured document.

The ELA reference of Anthropic's `k12-lesson-differentiation` skill says that the outline defines the content and order of the teacher plan's `sections`. Each `##` heading becomes one section, and the body under it becomes that section's blocks. The outline includes headings such as these:

```markdown
## Learning Objective
## Differentiation Overview
## Tier Design
```

Two block types have assigned uses. Claude is told to use `from_shared` blocks for the standard, the misconceptions and the exit ticket, and `labeled` blocks for the bold fields. The document that results is the one identified as `id: teacher_plan`.